**A 400 error when asking for "just JSON"**

For tagging secondhand furniture listings, a marketplace developer has long asked for loosely shaped JSON by setting `response_format` to `json_object`. The same code, sent to Claude through an official OpenAI SDK, comes back with a 400 error. Switching the setting to `text` fails in the same way.

The OpenAI SDK compatibility layer for the Claude API accepts one form of `response_format` only: `json_schema` with `strict: true`. Both `json_object` and `text` are rejected with a 400 error.

To get JSON tags, the developer writes a JSON schema for the fields the marketplace needs, such as category, material and condition. The request then uses the `json_schema` form with `strict: true`. The prompt should ask for the same keys and values that the schema defines.